Claude Tag changed how channel watching begins in the Claude Code 2.1.273 release. Previously Claude watched related public channels only when asked. The release changed it to start watching them on its own, and Anthropic's changelog gives the example of an incident channel that a conversation depends on.